Telling a model "Be concise." did not capture all the available savings in Anthropic's August 18, 2026 triage test on Claude Sonnet 5. The two-line baseline carried that phrase, and a stricter prompt still cut output tokens by 39%. The stricter prompt demanded exactly one line, enumerated three permitted decisions and seven permitted labels, held the reason to a single clause under 15 words, and closed with "Output nothing after that line." The form it required was:

```text
DECISION | LABEL | REASON
```